**Q: Done experimenting with the scheduled reviewer script from the Claude Cookbook. What did it leave on my machine?**

Two things need removing after you run `scheduled_review.py`, the recipe's Python script for the Claude Agent SDK. The first is the `.last_review_session` file in the script's service directory; delete it. The second is the session transcripts that the runs wrote under `~/.claude/projects/`; delete the matching project folder there to remove them. If you set `CLAUDE_CONFIG_DIR`, the transcripts are under the `projects/` directory inside that location instead. Running the notebook also writes four sample files into `demo_repo/`, which the notebook's cleanup code removes.